**`cma-server-admin` replaces a failing admin command**

`cma-server-admin` is the tool that operators of self-hosted Claude Managed Agents use in place of the old admin CLI's `find-message` command. That command began to fail with version 0.20.0. The replacement is in the new release's archive, the `.tar.gz` file that you extract for the upgrade, so take it from there when you move from 0.18.0 or an earlier release.